**Q: Claude just finished replying, I appended a `role: "system"` message right behind its turn, and got a 400. What did I do wrong?**

The position is the problem. On Claude models that accept system messages, a mid-conversation `role: "system"` message belongs after the newest user message. If Claude's turn is currently the last item in `messages`, hold the instruction until the next user message has been added, then append the system message behind it.

A user message that carries tool results counts too, so during a tool loop you can place the instruction after the message that returns those results. The Claude API answers with a 400 error when a request breaks the placement rules for system messages.